Why does a recipe object from Claude structured outputs lack a `servings` value that the input clearly contained? Check whether the schema names that key. In the schema below it does not, so Claude has no way to return it. The key must be added to `properties`, or as a field of the class or schema handed to the SDK. The cause is the rule that objects set `additionalProperties` to `false`. Claude 5.5 and earlier models differ on some rules.

```json
{
  "type": "object",
  "properties": { "dish": { "type": "string" } },
  "required": ["dish"],
  "additionalProperties": false
}
```